A surgeon about to lead his first device trial asks a regulatory colleague which rules he personally has to follow when getting participants' agreement and keeping a record of it.

She points him to Section 10.1.1, Informed Consent Process, in the NIH/FDA clinical protocol template carried by the clinical-trial-protocol skill in Anthropic's anthropics/healthcare GitHub repository. It sets two levels of obligation for obtaining and documenting informed consent. The investigator "must comply" with applicable regulatory requirements, and the template gives 45 CFR Part 46, 21 CFR Part 50 and 21 CFR Part 56 as examples. The investigator also "should adhere" to ICH GCP, the International Conference on Harmonisation's Good Clinical Practice guidance. Since the three regulations are introduced with "e.g.," they illustrate the applicable requirements and are not presented as a complete list.